# The `/telegram:configure` Skill in Anthropic's Telegram Plugin

The Telegram plugin in Anthropic's claude-plugins-official GitHub repository connects a Telegram bot to a Claude Code session through an MCP server. Among its components is a user-invocable skill named `configure`, run as `/telegram:configure`, whose job is to set up the Telegram channel by saving the bot token and reviewing the access policy. The skill's description lists the situations it is meant for: the user pastes a Telegram bot token, asks to configure Telegram, asks "how do I set this up" or "who can reach me," or wants to check channel status.

Its frontmatter declares a short list of allowed tools, with Bash limited to four command patterns:

```yaml
allowed-tools:
  - Read
  - Write
  - Bash(ls *)
  - Bash(mkdir *)
  - Bash(echo *)
  - Bash(chmod *)
```

Before doing anything else, the skill has Claude work out the state directory, the folder where the plugin keeps its files. That location can be overridden for multi-bot or per-project setups, so the skill resolves it with one command:

```bash
echo "${TELEGRAM_STATE_DIR:-${CLAUDE_CONFIG_DIR:-$HOME/.claude}/channels/telegram}"
```

`TELEGRAM_STATE_DIR` wins if it is set. Otherwise the path is `channels/telegram` under `CLAUDE_CONFIG_DIR`, and failing that, under `$HOME/.claude`. The default is therefore `~/.claude/channels/telegram`.

What happens next depends on the argument, and there are three branches. Run with no arguments, the skill shows status and guidance. Given a `<token>`, it saves the bot token. Given `clear`, it removes the token by deleting the `TELEGRAM_BOT_TOKEN=` line from the `.env` file in the state directory, or the whole file if that line is the only one in it.